The README for Anthropic's Small Business plugin for Claude describes "approval gates everywhere." Each skill pauses before taking action, and nothing is sent, posted, paid or written to the user's systems without an explicit yes. Coding bills requires one approval and paying them requires a separate one. Payroll is staged, which leaves the user to press the button.